The cellar door in a retired nurse's hobby game refuses to open, even after the hero picks up the key. She builds in RPG Maker MV on weekends and would like to ask about it in ordinary language: "Why does this door not open?"

Her question matches the stated purpose of `rpg-maker-helper`, the skill included in the RPG Maker Helper plugin by oasis-b in the Claude marketplace. The skill's description lists when it is meant to be used: when a user works on an RPG Maker MV or MZ game, asks how something in their project works, asks why an event, door, quest or switch does not do what they expect, or wants bugs found. She meets two of these conditions at once, since she is working on an MV game and asking why a door misbehaves. RPG Maker Helper is read only, so she makes the repair herself.